An equity research associate has typed the same long briefing into Claude every quarter and wants to package it once so Claude can reuse it. She has never built such a package and is looking for instructions.

Anthropic's anthropics/financial-services repository on GitHub contains a guide for this job: the skill-creator skill, in the financial-analysis vertical plugin at `plugins/vertical-plugins/financial-analysis/skills/skill-creator/SKILL.md`. A skill is a self-contained package that extends Claude's capabilities, and skill-creator is a guide to creating effective ones. Its description says when it applies: "when users want to create a new skill (or update an existing skill) that extends Claude's capabilities with specialized knowledge, workflows, or tool integrations." The associate's briefing is specialized knowledge plus a workflow, so it fits. The same guide would also apply later, when she revises the skill after her process changes.